**Q: About to upgrade our Claude Code self-hosted runner to 2.1.340. Is there a breaking change I need to handle first?**

Open `managed-settings.json` before you update. In a change marked as breaking, Claude Code 2.1.340 (December 8, 2026) made self-hosted runner sessions use the cloud provider and the sign-in command found in that file, and the usage lands on your own cloud bill. If the file holds a cloud provider or sign-in command that you don't want runner sessions to use, delete it first and update afterward.